**`query()` in the Claude Agent SDK for Python**

`query()` is an async function for querying Claude Code. It takes a `prompt` and returns an `AsyncIterator` of response messages, so the caller consumes its result with `async for`. The smallest working program places that loop in an `async def main()` and starts it with `anyio.run(main)`:

```python
import anyio
from claude_agent_sdk import query

async def main():
    async for message in query(prompt="What is 2 + 2?"):
        print(message)

anyio.run(main)
```